**Getting one sequencing run straight from SRA**

To pull a run such as SRR6357070 from SRA into a local `./fastq` folder after an ENA download has failed, the bio-research plugin's nextflow-development skill prescribes a two-command sequence. Both commands are launched with `conda run` in an environment called `sra_tools`, created beforehand from the bioconda `sra-tools` package:

```bash
conda create -n sra_tools -c bioconda sra-tools
conda run -n sra_tools prefetch SRR6357070
conda run -n sra_tools fasterq-dump SRR6357070 -O ./fastq
```

The first tool applied to the accession is `prefetch`, and `fasterq-dump` follows it.